To keep randomization intact and take a conservative view of efficacy, a trial analysis can include everyone who was randomized and leave each person in the assigned arm, even if that person ended up receiving a different treatment. Nobody is dropped. Protocols drafted with the clinical-trial-protocol skill from Anthropic's anthropics/healthcare repository use this group as their main efficacy population, under the name Intent-to-Treat, or ITT.